Should cleanup begin after a certain number of tool calls, or after the prompt grows to a certain size? Tool result clearing on the Claude API supports both. It belongs to context editing, which is in beta under the header `context-management-2025-06-27`, and by default it measures size, starting once 100,000 input tokens are exceeded. A developer who thinks about an agent's history in terms of tool activity can express the threshold in `tool_uses` rather than `input_tokens`. That choice is made in the `trigger` option of the `clear_tool_uses_20250919` edit.